One-to-one copying of MCP tool definitions into Claude Managed Agents (beta) custom tools falls short in two situations. In the first, a pair of servers both offer `create_ticket`, but a name must be unique within the agent. In the second, Pydantic or a similar generator has split a schema into shared pieces, while the API rejects reference keywords such as `$ref`. The name clash calls for a hand-written wrapper under a prefixed name that invokes the original tool. The split schema calls for inlining its `$defs` ahead of the declaration.